**Lab: keeping log output outside the stopwatch in the Anthropic Python SDK**

You want a duration that does not include the time your logger spends printing. Middleware, the functions that the Anthropic SDK runs around each request attempt, can be arranged to give that result.

```python
import time
from anthropic import Anthropic

def logging_middleware(request, call_next):
    print(f"-> {request.method} {request.url}")
    response = call_next(request)
    print(f"<- {response.status_code}")
    return response

def timing_middleware(request, call_next):
    start = time.perf_counter()
    response = call_next(request)
    print(f"took {time.perf_counter() - start:.2f}s")
    return response

client = Anthropic(middleware=[logging_middleware, timing_middleware])
```

**Step 1: read the list.** Registration order determines nesting. Each entry wraps the entry that follows it, so the first one is outermost: its lines above `call_next` execute earliest and its lines below `call_next` execute latest.

**Step 2: trace a call.** The logger prints its `->` line, the timer records `start`, the timer prints the duration once the response returns, and the logger finishes with its `<-` line. Both of the logger's prints fall outside the measured interval.

**Step 3: time a single request.**

```python
client = Anthropic(middleware=[logging_middleware])
message = client.with_middleware(timing_middleware).messages.create(
    model="claude-opus-5-6",
    max_tokens=1024,
    messages=[{"role": "user", "content": "Hello, Claude"}],
)
```

The trace matches step 2. Python, like every Anthropic SDK except C#, puts middleware added for one request after the client's own, so the logger again encloses the timer. `with_middleware()` returns a copy that shares the original HTTP client, so do not close the copy.

**Step 4: swap the list from step 1.** With `timing_middleware` first, the timer becomes the outer layer and the measured interval includes both prints.